**Case study: Claude API federation on a managed Kubernetes provider other than EKS, GKE or AKS**

A small team rents a cluster from a regional hosting company and wants its pods to reach the Claude API through Workload Identity Federation (WIF), which authenticates a pod by its cluster-signed JWT.

Their first concern was whether an unlisted provider could work. It can, because projected service account tokens with the API server as OIDC issuer are native to Kubernetes and used by every distribution. AWS EKS, Google Cloud GKE and Azure AKS have a provider-managed issuer URL to look up. A cluster from any other managed provider, or any other distribution, follows the general Kubernetes setup and registers the issuer URL it reports. This cluster does not run SPIRE, which would have called for the WIF with SPIFFE setup.

Next came the kube-apiserver flag `--service-account-issuer`, a prerequisite that most distributions set by default (on kubeadm, typically to `https://kubernetes.default.svc.cluster.local`). The developers could not see the API server configuration, so their platform team confirmed the value.

The remaining choice was how Anthropic would get the JWKS, the keys that validate token signatures. Had the JWKS endpoint been reachable from the public internet over HTTPS on port 443, the issuer would have used `"jwks": {"type": "discovery"}`. It was not, so the team chose `"type": "inline"` and fetched the keys from inside the cluster:

```bash
kubectl get --raw /openid/v1/jwks
```

They pasted what the `keys` array contained into `jwks.keys`, without the enclosing `{"keys": [...]}` object.

Inline mode left them one ongoing duty. When the cluster rotates its service account signing key, a rare event usually tied to cluster upgrades, exchanges fail with a signature error until someone pushes the new JWKS to the issuer.